An administrator wants to know now, rather than tomorrow, whether this morning's agent sessions on a self-hosted Claude Managed Agents server contained anything risky. Clicking **Run check** in the server's console starts a review immediately. Without that click, Claude Haiku 5.5 reviews new or changed sessions once a day. Both the scheduled and the on-demand reviews belong to risk detection, which has to be turned on for the agents.